**DevTools port: why outside rules leave it open to pages**

A DevTools port listening on loopback in the browser's container lists the open tabs and the address that controls each of them. For agents built on the browser toolset (beta, Anthropic Python and TypeScript SDKs), a web page can reach this port when all network rules are enforced outside the container, as a Kubernetes NetworkPolicy or a cloud firewall is. Loopback traffic is invisible to those rules, which leaves every other service listening there equally reachable.